**Overriding settings per fallback model while streaming**

To give a fallback model its own `output_config` on a streamed Claude request, check your language first. Python, Go, and PHP carry all fields of a fallback entry (one item in your list of models to try after a refusal) into the streamed retry. TypeScript, C#, Java, and Ruby use nothing from the entry except `model` and `speed`. This split applies to streaming requests handled by the client-side refusal fallback middleware, which is in beta in the Claude SDKs.